`CLAUDE_CODE_PLUGIN_SEED_DIR` gives Claude Code the path to one or more read-only plugin seed directories, separated by `:` on Unix or `;` on Windows. A seed directory is a pre-populated plugins directory, and the variable exists for bundling one into a container image. At startup, Claude Code registers marketplaces from these directories and uses the pre-cached plugins without re-cloning.

```bash
export CLAUDE_CODE_PLUGIN_SEED_DIR="/opt/seed/base:/opt/seed/team"
claude
```